**Audio streamed to `pivot.claude.ai`**

One feature of Claude's Office add-ins uses a WebSocket connection to `pivot.claude.ai` to stream the user's audio, and it sends the user's Claude access token as well. Both are passed on to Anthropic's transcription service, and the transcribed text comes back to the add-in. Two conditions must hold for this to be offered: sign-in with a Claude account, and inference directed to `api.anthropic.com`. The Claude for M365 feature that works this way is dictation.